A freelance translator hears from a colleague that he does his drafts with Claude Sonnet 5.5. She works in Claude Desktop on a laptop that she last updated in mid-September 2026, and she wants to try that model herself.

The app version is the first thing to check. Support for Claude Sonnet 5.5 was added in Claude Desktop v2.9939.4, released 2026-09-27, which bundled Claude Code 2.1.284. Her installation predates that release, so she updates Claude Desktop to v2.9939.4 or later. The release just before it, v2.9939.2 from 2026-09-24, is not new enough. Model support was the listed addition in v2.9939.4, and that release had no user-facing changes specific to Cowork or to third-party deployments.